Every month an operations lead at a freight brokerage asks an agent for a carrier performance summary, and every month she wonders whether it is really finished or only formatted nicely. She has a clear idea of what a complete summary contains but no time to audit each one.

Outcomes, a feature of Claude Managed Agents (in beta), fits this need. It gives the session a second agent whose only job is to check the work. She writes a rubric, a text that spells out what "done" looks like and how to verify it. The platform then provisions a grader in its own context window, separate from the writer agent that produces the summary. The grader reads the finished artifact against her rubric after each writer turn, and either passes it or hands back a list of gaps for the writer to fix.